**There's a row called "Cases, transcripts" on my workspace details. What value is it supposed to have once EFS is on?**

It should name your own storage bucket. On Claude Models on Google Cloud (Anthropic managed), reading that row is the Claude Console check for a workspace that uses Enterprise Frontier Safeguards (EFS), which is in beta. Go to the Workspaces page at https://platform.claude.com/settings/workspaces, select the EFS workspace, and find **Cases, transcripts** under **Data retention**. The expected value is the bucket that you chose under **Safety Case and Transcript storage** when you turned on EFS. If the row isn't there, or it names anything other than your bucket, don't send real traffic yet. Contact your Anthropic account team first.